Being on call means that Sofia starts each morning by clicking through GitHub: new issues, waiting pull requests, failed builds and security warnings, across one public project and two private ones. She would like an agent to gather all of it.

The official GitHub MCP server suits this. An MCP (Model Context Protocol) server gives an agent tools for an external system, and this one gives a Claude Agent SDK agent over 100 tools for GitHub's ecosystem. They range from managing issues and pull requests to monitoring CI/CD workflows and analyzing code security alerts, and the server works with both public and private repositories.

In Python, Sofia defines a server named `github` that runs the `ghcr.io/github/github-mcp-server` image with Docker, passes it to `mcp_servers` in `ClaudeAgentOptions`, and sets `allowed_tools=["mcp__github"]`. Docker must be running, and she needs a GitHub Personal Access Token.